**Q: I assume Claude with auto mode off did worse on prompt injection than GPT-5.6 Sol with Codex's review mode on. Correct?**

It went the other way in the Trajectory Labs evaluation commissioned by Anthropic, which used product versions as of July 17, 2026 and reported on Claude Fable 5, Opus 5, and Sonnet 5. Anthropic's latest models running in Claude Code's `bypassPermissions` mode without additional safeguards had a 0.09% average attack success rate. GPT-5.6 Sol had 5.83% in Codex's Auto-review mode and 19.03% in Full Access mode. Rates differed between tasks where tools return results as text and tasks requiring browser interaction through screenshots, and OpenAI models showed higher attack success rates on browser tasks.